Post-processing raw JSON is how a sheet-music transposer app, written in Go, currently changes the type of one value in its Claude API requests: marshal the struct, patch the text, send it by hand. The maintainer wants to drop that step.

Request structs in the Anthropic Go SDK have a `.SetExtraFields(map[string]any)` method that sends non-conforming fields in the request body. An extra field overwrites any struct field with a matching key. Given an example request struct `p` whose `x` the API specifies as an int:

```go
p.SetExtraFields(map[string]any{
	"x": 0.01, // sent as a float instead of an int
})
```

For security reasons, `SetExtraFields` must be used only with trusted data. A value that the maintainer writes in code, as above, qualifies. A map filled from whatever the app's visitors submit does not belong in this call.